**`OTEL_RESOURCE_ATTRIBUTES` and Claude Code metrics**

`OTEL_RESOURCE_ATTRIBUTES` holds attribute values for Claude Code's OpenTelemetry (OTEL) telemetry. Version 2.1.161, released on June 2, 2026, started including those values as labels on metric datapoints. With the labels in place, usage metrics can be sliced by custom dimensions, for instance by team or by repo.